**`Batches.Results` doesn't compile in C#**

*I wrote `client.Messages.Batches.Results(batch.ID)` to fetch my Claude batch output and the compiler can't find it. Am I missing a using directive?*

Your imports aren't the problem. The Anthropic C# SDK has no method named `Results` on the batches service. For the Message Batches API, the method that returns a batch's results is `ResultsStreaming`, and it takes the batch ID.

```csharp
await foreach (var item in client.Messages.Batches.ResultsStreaming(batch.ID))
{
    Console.WriteLine(item.CustomID);
}
```

Rename the call and iterate it with `await foreach`, as shown. The variable `client` is an `AnthropicClient`, and `batch` is the object returned by `Create` or `Retrieve`. Make the call after `batch.ProcessingStatus` has reached `"ended"`.